Rill, as its plugin listing in the Claude marketplace describes it, is a code-first business intelligence (BI) tool. A Rill project is built from resources written in YAML and SQL, and those resources are organized as a declarative DAG, a directed acyclic graph. The Rill plugin gives an agent skills for working with projects of this kind.